A trivia game's moderation screen showed a player profile beside a flagged message last month. Today, after a refresh over HTTP, the same field is empty, and the developer suspects a bug.

The Safety Cases API, a beta part of the Compliance API, sets `transcripts[].user_profile_id` to `null` in two situations: when there is none, and when the message is more than 28 days old. The age of the message can explain the change. Safety Case files, which Anthropic can write to a bucket in your own cloud account, behave differently: the `user_profile_id` key is left out if there's none. Closed cases differ too. In the API, a closed Safety Case always has a `status.reason`, while in a file `status.reason` can be `null`. Code that reads both forms needs to handle a `null` value and a missing key.